**When `ant` gained Managed Agents multiagents, outcomes, webhooks and vault validation**

*Question:* We're running `ant` 1.6.0 and want to try Managed Agents outcomes and webhooks. Are we already covered, or is an upgrade needed?

*Answer:* You are one release short. Anthropic's `ant` CLI (anthropics/anthropic-cli) added that API support in version 1.7.0, released on 2026-05-06, the day after your 1.6.0 (2026-05-05). The 1.7.0 release bundled four additions: Managed Agents multiagents, outcomes, webhooks and vault validation. Note that agent and deployment webhook events were a separate, later addition in 1.14.0 (2026-06-30), so pick that release if those particular events are what you want.